The person who schedules a lab's shared GPU gets a request from a scientist who does not want to design anything yet. He only wants to learn whether his scoring setup treats known binders and known non-binders sensibly, and the scheduler needs a time estimate.

The PD-L1 sample of the binder-gauntlet skill in anthropics/life-sciences has a use for exactly this case: calibrating the screen on its own, as set out in Part 3 of `rubric.md`. The screen is the test that candidate designs are put through. For calibration, the scientist runs the reference control panel through his screen and nothing else. That panel holds positives such as human PD-1, negatives such as shuffled PD-1 and barstar, and a barstar-with-barnase ceiling on a different target. The sample README puts the cost at about one GPU-hour, which is the figure the scheduler can book against.